The customer-support plugin in Anthropic's GitHub repository anthropics/knowledge-work-plugins lets Claude triage tickets, draft responses, package escalations and research customer context. It also turns resolved issues into knowledge base articles. Seven connectors, which link Claude to external tools, are listed for it: Slack, Intercom, HubSpot, Guru, Jira, Notion and Microsoft 365.